**Usage that comes from outside the main conversation**

The requests in your main Claude Code conversation may be only part of what a session consumes. Additional requests originate from each subagent, from each agent that a dynamic workflow spawns, and from each teammate in an agent team for as long as it is working. To see how much of your usage belongs to subagents, look at the attribution breakdown.